Porting a file-listing step between tools means rewriting how its beta header is supplied. Take a step that lists one Claude Managed Agents (beta) session's files with the `scope_id` filter, which requires `managed-agents-2026-04-01`. Tried first in the `ant` CLI, it carries the flag `--beta managed-agents-2026-04-01`. Moved to a plain HTTP client, it sends `anthropic-beta: managed-agents-2026-04-01` as a request header. Rewritten with the Anthropic SDK, it passes `betas: ["managed-agents-2026-04-01"]`, since `client.beta.files` does not add the header itself.